For a seller of a Claude-powered agent or product, there is a way to let teams pay with part of their committed Anthropic spend. The seller must first apply for a listing, and once the product is listed, customers can put a portion of that commitment toward buying it. Anthropic described this arrangement on September 23, 2026 as the path for product sellers into the Claude Marketplace.